**Not a developer yet, just trying things in the claude.ai chat window. How many photos can I drop in, and how large can they be?**

A single message on claude.ai holds up to 20 images, and every image must be 10 MB or smaller. You can upload them as you would any file, or drag and drop them into the chat window.

These numbers are specific to claude.ai. If you later move to the Claude API, the count is set per request: 100 images for models with a 200k-token context window and 600 for all other models, with a stricter dimension limit applying once a request passes 20 images.